While working in the coding part of Claude's desktop app, Noor added a community catalog of add-ons and installed a changelog writer from it. Now she opens an ordinary chat to draft release notes, and neither the catalog nor the add-on appears.

The catalog is a user-added plugin marketplace. In Claude Desktop on third-party (3P), a marketplace that a user adds stays in the part of the app where they added it, which is either **Code** or the rest of Claude Desktop. Plugins installed from it in **Code** load only in Code sessions.

For chats, Noor needs the marketplace added, and the plugin installed, outside **Code**. This depends on her administrator: with `userPluginMarketplacesEnabled` set to `false`, users can't add or use their own marketplaces in the app. The key defaults to `true`.